Three areas of a team's setup tend to get revised after the first interview with Anthropic's commercial-legal plugin. One is who can approve what: the escalation thresholds and approval matrix. Another is the playbook's positions on limitation of liability, indemnity and DPA. The third is the "one thing", the deal-breaker that the team named. The claim that these are the most often adjusted parts of the practice profile is made by the plugin's `cold-start-interview` skill in the claude-for-legal repository.